One day for a running proof of concept, and under a week for design documentation, development steps and implementation: Anthropic reported these timings for a security platform that its Detection Platform Engineering team created on top of its regular duties. The team worked with Claude Code, which technical lead Jackie Bow called "both a design partner and collaborator." The detection and response platform they produced is CLUE, or Claude Looks Up Evidence.